Sketching a wildlife-photography critique bot, a developer draws two code paths: a normal request, and a special one for when the chat has become very long.

One path is enough with compaction, the Claude API's beta server-side summarization for Fable / Mythos 5/5.1/5.2, Opus 4.6+ and Sonnet 4.6+. Every turn sends the same request, and compaction triggers by itself when the context grows large (default trigger: 150K input tokens). In TypeScript:

```typescript
const client = new Anthropic();
const messages: Anthropic.Beta.BetaMessageParam[] = [];

async function chat(userMessage: string): Promise<string> {
  messages.push({ role: "user", content: userMessage });

  const response = await client.beta.messages.create({
    betas: ["compact-2026-01-12"],
    model: "claude-opus-5-6",
    max_tokens: 16000,
    messages,
    context_management: { edits: [{ type: "compact_20260112" }] },
  });

  messages.push({ role: "assistant", content: response.content });

  const textBlock = response.content.find(
    (b): b is Anthropic.Beta.BetaTextBlock => b.type === "text",
  );
  return textBlock?.text ?? "";
}
```

The function records the photographer's message, calls the API, stores the complete content and returns the reply text. Storing `response.content` whole preserves the `compaction` block that later requests must carry.